The `page` query parameter on Claude API list endpoints takes an opaque cursor, a value copied from a previous response's `next_page` or `prev_page` field. On endpoints that support sorting, the `order` parameter sets the direction to `asc` or `desc`, and a cursor is tied to the direction in effect when it was created. A `page` value obtained under `order=desc` is valid only for requests that also use `desc`.